**The auto-resume helper as an alternative to token handling**

An auto-resume helper makes the Anthropic SDK continue paused Resumable Messages turns (Claude API, beta), so the application doesn't pass resumption tokens back itself. The developer supplies the helper when creating the client and sets a limit on the resuming requests of each turn. The SDK then returns the output of all the requests as one response. Cost still follows the request count, because the API bills each of those requests.